# Decision guide: which Claude Code managed setting restricts what

Managed settings are the highest-priority configuration in Claude Code, and developers cannot override them from user or project settings. Claude Enterprise gives an Owner or Primary Owner a native admin console page for them. Claude Console (API) organizations have no native UI, although settings can be pushed to developer machines through MDM or configuration management. Start from the requirement and pick the key.

**"Everyone has to work in sandbox mode."** Set `sandbox.enabled` to `true`. In managed settings, this forces sandbox mode across the organization.

**"Commands must not execute outside the sandbox."** A separate key covers this: give `sandbox.allowUnsandboxedCommands` the value `false`, which blocks unsandboxed execution. An administrator with both sandbox requirements sets both keys.

**"Only hooks we have vetted may run."** Choose `allowManagedHooksOnly` with `true`, and only managed and admin-approved hooks run. Two similarly named keys govern other things: `allowManagedPermissionRulesOnly` concerns permission rules, and `allowManagedMcpServersOnly` concerns the MCP server allowlist.

**"Developers should choose from a fixed set of models."** The `availableModels` allowlist restricts Claude Code model selection.

**"That list must also apply to the Default model option."** Add `enforceAvailableModels` set to `true`. It extends the `availableModels` allowlist to Default, so it is used together with that list.

Whichever keys you pick, keep them in the managed source that is in effect. Server-managed settings from the admin console are checked first, and if they deliver any keys, settings that IT deployed to devices are ignored entirely. The `/status` command shows the active source.